Getting a clean label out of a reply that also contains Claude's reasoning takes two steps with the Anthropic Python SDK. Suppose the prompt requests `<response><scratchpad>...</scratchpad><category>Label</category>`, with the analysis in the scratchpad. First, the request sets the closing category tag as a stop sequence. Second, only blocks whose `type` is `"text"` are concatenated, and the piece after the final `<category>` is kept.

```python
response = client.messages.create(
    messages=[{"role": "user", "content": prompt}],
    stop_sequences=["</category>"],
    max_tokens=4096,
    model="claude-haiku-5-5",
)
text = "".join(b.text for b in response.content if b.type == "text")
category = text.split("<category>")[-1].strip()
```

This parsing pattern comes from the Claude Cookbook's insurance ticket guide, "Classification with Claude."